**An OCR pipeline that was aligned last month**

Imagine an OCR pipeline that scales every page to fit a high-resolution-tier Claude model and uses the returned boxes directly. If the team moves to a standard-tier model, or starts taking pages from another upstream feed, Claude may begin resizing images on the server again, and by default it raises no error. Pre-resizing holds only while the sizes stay right for the model being called. To make such a change fail loudly with a 400 `invalid_request_error`, give each image block in the Messages request `"transformations": {"oversized_image": "error"}`.